**Transfer restrictions on Anthropic stock**

Anthropic has both preferred stock and common stock, and its bylaws place transfer restrictions on both. The central rule is approval by Anthropic's Board of Directors. When Anthropic stock, or any interest in Anthropic stock, is sold or transferred without that approval, the transfer is void. Anthropic will not recognize it on its books and records.

The consequence falls on the buyer. A person who pays for Anthropic shares in a sale that lacked proper board approval has entered an invalid transaction. Anthropic does not recognize that person as a stockholder, and the person holds no stockholder rights.

Special purpose vehicles, usually shortened to SPVs, are addressed by a specific rule. Anthropic does not permit an SPV to acquire its stock, and under the transfer restrictions any transfer of shares to an SPV is void. The prohibition covers financing rounds in both directions of time: an offer to invest through an SPV in one of Anthropic's past rounds is prohibited, and so is an offer tied to a future round.

The restrictions also explain why products sold to ordinary investors are risky regardless of their packaging. A third party may claim to sell Anthropic shares to the general public as a direct sale, as a "forward contract," as a tokenized security, or through some other mechanism. In each case Anthropic warns that the seller is likely offering an investment that may have no value, because the transfer restrictions in the bylaws extend to any interest in Anthropic stock, not only to the shares themselves.

Anthropic provides this information as general guidance about its restrictions and about potential scams. It is not legal or financial advice.